**Q: I'm trying to run a Cost Basis Inventory report in TRES Finance and it wants an id for the asset class. Where am I supposed to find that?**

Query the `assetClass` list in the TRES Finance GraphQL API. The tres-report-create skill, part of the TRES Finance plugin for Claude Code, documents this form, where `N` is the number of results you want:

```graphql
query { assetClass(limit: N) { results { id name symbol } } }
```

Each result carries an `id`, a `name` and a `symbol`. Take the `id` of the class you need and pass it as the single value of `children_Asset_AssetClass_In: [String]` when you trigger `COST_BASIS_INVENTORY` through the `transaction` query. The report requires exactly one asset class.